Databases, authentication, and custom domains are the features that one Claude marketplace listing says come with the apps its server produces. The starting point is a prompt, and the claimed outcome is a live, deployed app. That listing belongs to Replit, and the component it describes is Replit's MCP (Model Context Protocol) server. Replit Agent is named there as the technology powering the server as it turns prompts into apps.